Crunchbase MCP, a Claude marketplace listing for private market data, lets users save companies to lists as they come across them. Crunchbase describes the result this way: "A search today becomes a pipeline you monitor over time." The lists persist as something a user can return to later. Four of its tools concern lists:

```
cb_list_create
cb_list_add_entities
cb_list_get
cb_list_query
```